People using a trip-planning assistant built on Claude Opus 5.5 often read an itinerary, check with their travel companions, and answer 20 minutes later. The developer sees each late reply reprocess the whole conversation as if it were new.

Those replies arrive after the default 5-minute prompt cache entry has expired. Claude's prompt caching also has a 1-hour lifetime (TTL), set on a content block like this:

```json
"cache_control": {"type": "ephemeral", "ttl": "1h"}
```

A 1-hour write costs 2× the base input price. That premium pays off in one window only: when requests sharing the prefix start 5 to 60 minutes apart. A user replying after 20 minutes fits. So does an agentic side-task or a generation that runs past 5 minutes between reads. Shorter gaps already keep a 5-minute entry alive, and gaps over an hour outlast both lifetimes.